**Windows settings in the Anthropic Sandbox Runtime: a reference briefing**

The Anthropic Sandbox Runtime (srt) enforces filesystem and network restrictions on processes at the OS level. Its Windows support is labelled alpha. The cross-platform `filesystem` and `network` blocks apply on Windows too, and the settings specific to Windows live under a `windows` key.

**`windows.backend`** accepts `'mxc'` or `'srt-win'`, and the default is `'srt-win'`. If `'mxc'` cannot run the configuration on the host, `initialize()` throws a `WindowsSandboxError` with code `backend_unsupported`. Neither backend falls back to the other, so the caller decides what to try next.

**`windows.proxyPortRange`** is an inclusive `[low, high]` range of ports inside which the JS proxies bind. It must match the range given to `windows-install --proxy-port-range`, whose default is `[60080, 60089]`. The reason is that the loopback PERMIT in the Windows Filtering Platform (WFP) covers only that range.

**`windows.sublayerGuid`** names the WFP sublayer GUID under which the filters were installed. Leaving it out selects the compile-time default. Set it only when enterprise tooling installed the filters under a custom sublayer.

**`windows.srtWin.path`** points to the `srt-win` binary. Without it, srt resolves the packaged `vendor/srt-win/<arch>/srt-win.exe`. It is meant for programs that embed `srt-win`'s CLI into a multicall binary. Spawns then pass `--srt-win` as `argv[1]`, which lets the embedder's dispatcher route to `srt_win::run_from_args`.

A configuration that spells out the default backend and the install's default port range looks like this:

```json
{
  "windows": {
    "backend": "srt-win",
    "proxyPortRange": [60080, 60089]
  }
}
```